The cut list for a bookshelf stops at "two side panels, each," and the woodworking-plan app holds no token that could pick the turn up. Its developer would like `claude-sonnet-5-5` to finish that very line.

With the Resumable Messages beta (header `resumption-2026-10-08`) enabled, one recovery option is to ask Claude to continue. The request keeps the turn's complete blocks and places a new `user` message after them. The turn must be prepared before sending, which covers tool results and the removal of leftover blocks.

The half-written line needs extra care. Claude doesn't see an incomplete block, so "two side panels, each" is invisible to `claude-sonnet-5-5` by default. The developer makes it visible by copying that text into a `text` block and placing the block last in the `assistant` message.